**`From enterprise managed settings` in Claude Code**

`From enterprise managed settings` is the origin that `/permissions` shows in a rule's details when the permission rule comes from managed settings, which an organization deploys. In the full "is not matched by file permission checks" warning, the same origin appears in parentheses as `managed policy settings`. You can't change such a rule or clear its warning yourself. Forward the warning to whoever maintains your managed settings.